**Listing batches, Java?**

*Lost my batch IDs. How do I enumerate Claude Message Batches?*

Call `client.messages().batches().list()` in the Claude Java SDK, then chain `.autoPager()` onto the result to iterate over the batches. This line prints the ID of each one:

```java
client.messages().batches().list().autoPager().forEach(b -> System.out.println(b.id()));
```

Here `list()` makes the listing call, `autoPager()` gives you something to loop over, and each `b` is a batch exposing `id()`. Once you have found the ID you were missing, it can go into the other batch calls, such as `client.messages().batches().retrieve(...)` to check progress or `client.messages().batches().cancel(...)` to cancel that batch.